**Is there a way to send someone a file from a Claude chat using WeTransfer?**

Yes. The Claude marketplace lists a WeTransfer plugin that sends files from a chat through WeTransfer. It offers two ways to deliver them: it can give you a shareable link, or it can have the files emailed to recipients you name. Both routes use your own WeTransfer account, which you connect to the plugin. Once the account is connected, you ask in the conversation for the files to be sent, and you stay in the chat while the transfer is created.